**Questions from a Tenant Restrictions rollout**

A company has just turned on Tenant Restrictions for Claude, the control (for Enterprise plans and Console organizations) in which the corporate proxy injects a list of allowed organization UUIDs into Claude traffic. Its administrators field these questions.

*Where do I look up our UUID for the list?* Enterprise plan members have two places: Organization ID under Settings > Account, or the bottom of the page at Organization settings > Organization and access. Console organization members go to Settings > Organization.

*How do we check the configuration?* Run a request from the restricted network, using the organization's own API key:

```bash
curl https://api.anthropic.com/v1/messages \
-H "x-api-key: $CLAUDE_API_KEY" \
-H "anthropic-version: 2023-06-01" \
-H "content-type: application/json" \
-d '{"model":"claude-sonnet-4-6","max_tokens":1024,"messages":[{"role":"user","content":"Hello"}]}'
```

*What does a blocked person see?* A user whose organization is absent from the allowlist gets a 403 error. Its type is `permission_error`, its error code is `tenant_restriction_violation`, and its message reads "Access restricted by network policy. Contact IT Administrator."

*Do developers need to change how they use API keys?* No. Existing API key authentication remains unchanged.

*Does anything change away from the restricted network?* Networks that have no tenant restrictions configured see no impact, and standard authentication continues on unmanaged networks. This is why the test request is sent from the restricted network rather than from an unmanaged one.